# How to start a civil element chart with /claim-chart

The civil mode of `/claim-chart`, a skill in the litigation-legal plugin of Anthropic's claude-for-legal repository, maps the elements of a cause of action or affirmative defense against the evidence. It yields two main outputs: a chart pairing evidence with elements, and a gap list that tells the attorney what is missing. Select the mode with a flag:

```
/claim-chart --civil
```

1. **Name the claim.** State the cause of action or defense. Where there are multiple counts, the skill tells Claude to chart each one separately.
2. **Settle the side.** The default comes from `## Side` in the practice profile. A value of `plaintiff` means mapping the prima facie case, proving the elements. A value of `defense` means mapping gaps and affirmative defenses, disproving or avoiding the elements. Claude is instructed to confirm that this posture fits the matter before starting.
3. **Give the state and court.** Elements and pattern-instruction language vary by jurisdiction.
4. **Supply the pleading.** The complaint, counterclaim or answer is loaded so that the chart follows the counts actually pleaded instead of a generic version.
5. **Choose a path for the elements.** The template library, `references/element-templates.md` in the skill's directory, offers baseline elements, and the template selected should match the pleaded count. The custom path lets you define elements yourself or paste a jury instruction, statute or complaint count to be parsed into numbered elements. The third path covers affirmative defenses.

Treat any template as a baseline only, since the controlling pattern instruction or statute controls.